An appended system message is how the Claude Messages API takes on a rule discovered mid-session. On supported models such as Claude Opus 5.6, the developer adds an entry with the `system` role right after the latest `user` turn:

```json
{"role": "system", "content": "From now on, every suggestion must include explicit type annotations."}
```

Nothing earlier in `messages` is edited, so those turns remain byte-identical. If prompt caching is enabled through `cache_control` and the conversation meets the minimum cacheable prompt length, the request reads the prefix stored by the previous request from cache.